**How do I get the connection token for one of my org's MCP tunnels through the Admin API?**

The Claude Admin API has a Reveal Tunnel Token endpoint for this. Send `POST /v1/organizations/tunnels/{tunnel_id}/reveal_token`, substituting your tunnel's ID, and the response contains that MCP tunnel's current connection token.

Know before you write code against it that this endpoint is deprecated. It will be removed once a migration window ends. It remains usable for integrations that already depend on it during that window, but a new project should build on `/v1/tunnels` on the Claude API, which supersedes it.